**First time using federation in Python. What does the `anthropic.Anthropic(...)` constructor look like when my code, not a file, supplies the Idira SWA token?**

Import `WorkloadIdentityCredentials` from `anthropic` and pass an instance as `credentials`. Its `identity_token_provider` takes a function that returns the JWT-SVID, the identity token from Idira Secure Workload Access (SWA), as a string. The other arguments are your Workload Identity Federation IDs. This example needs `pip install spiffe` and `SPIFFE_ENDPOINT_SOCKET` set to the SWA Agent socket:

```python
import os
import anthropic
from anthropic import WorkloadIdentityCredentials
from spiffe import JwtSource

jwt_source = JwtSource()


def fetch_jwt_svid() -> str:
    return jwt_source.fetch_svid(audience={"https://api.anthropic.com"}).token


client = anthropic.Anthropic(
    credentials=WorkloadIdentityCredentials(
        identity_token_provider=fetch_jwt_svid,
        federation_rule_id=os.environ["ANTHROPIC_FEDERATION_RULE_ID"],
        organization_id=os.environ["ANTHROPIC_ORGANIZATION_ID"],
        service_account_id=os.environ["ANTHROPIC_SERVICE_ACCOUNT_ID"],
        workspace_id=os.environ.get("ANTHROPIC_WORKSPACE_ID"),
    ),
)
```

Pass the function itself, without calling it.